**Worked Example: Reconciling Stripe Payouts Against QuickBooks**

This example applies the matching logic from the month-end-prep skill in Anthropic's Small Business plugin. The amounts and dates are illustrative.

The Stripe connector returns payout objects along with the balance transactions inside each payout. The fields that matter are `id`, `arrival_date` (a Unix timestamp of the bank arrival date), `amount` (the net payout in cents) and `status`, and only payouts with status `paid` take part. Stripe, like Square, deducts fees before the payout, so net amounts are compared rather than gross sales.

For each processor deposit in the target month, the skill looks for a QuickBooks (QB) deposit that meets both conditions:

```
abs(QB.amount - processor.net_amount) < USD 0.50
AND abs(QB.date - processor.arrival_date) <= 2 days
```

1. A payout with `amount` 48210 (USD 482.10) arrives on April 10, and QuickBooks shows USD 482.10 on April 11. Both conditions hold, so it is RECONCILED.
2. A payout of USD 300.00 arrives on April 14, and QuickBooks shows USD 300.20 on April 18. The amount is close enough but the dates are four days apart, so the flag is DATE_MISMATCH, usually a low-priority timing difference.
3. A payout of USD 125.00 has no counterpart in QuickBooks at all, so it is flagged MISSING_IN_QB.
4. QuickBooks holds a USD 900.00 deposit that matches no processor record. It is flagged UNMATCHED_DEPOSIT and may be ACH, a check or other income.

One caution applies to users who run a platform on Stripe Connect, whose individual transfer payouts may look unusual. If payout patterns don't match expectations, the skill directs Claude to ask the user to confirm their Stripe account type.